**A close counts only when it is written**

A user who asks to close a nonconformance report (NCR) must never be told that it is closed unless the closed status was actually written. If reading or writing the site's Quality Register fails in that run, nothing was recorded, and the page cannot be edited in place. The reply has to state outright that the NCR remains unclosed in the register and explain why. This rule for failed closes comes from the `ncr-writeup` skill in the Claude for Manufacturing plugin.